# `inferenceTokenWarningPercent` in Claude Desktop

`inferenceTokenWarningPercent` is a managed configuration key that Claude Desktop added in v4.29.0 (2026-10-27). It takes an integer and is described as "Token limit warning". That spelling is the MDM key name, which administrators deploy through a plist or the registry. A local configuration file or a bootstrap remote configuration uses a different name for the same setting, `tokenLimitWarningPercent`, nested under `appearance`:

```json
{
  "appearance": {
    "tokenLimitWarningPercent": "<integer>"
  }
}
```